**Help-desk log: four tickets about Claude API span export**

Each ticket concerns an OpenTelemetry *destination*, the setting that tells the Claude API which OTLP endpoint receives its spans and how to authenticate there.

**Ticket 1: "My CLI command to delete an old destination fails."** The admin is signed in and works on the Claude API. Her terminal also exports `ANTHROPIC_API_KEY`. With that variable set, the CLI and the SDK send the key rather than her sign-in or token. Requests to add, change, or delete a destination should run with it unset.

**Ticket 2: "Deliveries report an HTTP error."** The status narrows the cause. For 401 or 403, recheck the authentication header. For 404, look at the path in the **OTLP endpoint URL** or the **Traces endpoint URL**. Status 408, 429, or 5xx suggests that the endpoint was overloaded, limited the request rate, or had an error. Any other 4xx means a refusal, for example over request size or format.

**Ticket 3: "Some requests have no API span, but our MCP server still got a `traceparent`."** That is expected when the client's `traceparent` header has the sampled flag off. The API emits no span for such a request. It still passes the trace context to servers attached through the Messages API or Managed Agents MCP connector and keeps the flag, which lets the server tell whether to record spans.

**Ticket 4: "We chose Full content, yet spans lack prompts and responses."** Check whether the organization has a HIPAA or FERPA data-handling restriction with Anthropic, which might be the cause.